A team builds a help desk assistant for a furniture retailer. Its hundreds of tools were written by different people, with names that follow no shared scheme but descriptions in ordinary English. The team wants Claude to look tools up by describing the job in words.

The BM25 variant of the Claude API's tool search tool works that way. Tool search lets Claude find and load tools on demand, and under BM25 the searches are natural language queries of up to 500 characters. The other variant, regex, has Claude write Python `re.search()` patterns. Both are available on Claude 4.5 and later models.

The team adds this entry to the `tools` array:

```json
{"type": "tool_search_tool_bm25_20251119", "name": "tool_search_tool_bm25"}
```

They also set `"defer_loading": true` on the tools meant to load on demand. In responses, each search appears in a `server_tool_use` block, with the wording under `query` in its `input`.